**Consistent workflows with room for individual choice**

An organization may want its teams to follow the same approved workflows while individual users keep some control over their own setup. According to Anthropic's December 18, 2025 announcement, both aims are served by one feature on the Claude Team and Enterprise plans. Admins roll out skills (repeatable workflows Claude has been taught) to everyone, and users can turn individual ones off. That feature is central skill provisioning.